**`state.disabled.reason` in `anthropic_beta_telemetry_destination`**

`state.disabled.reason` is a read-only attribute of the `anthropic_beta_telemetry_destination` resource in the Anthropic Terraform provider, currently a public beta. That resource represents an OpenTelemetry destination: an OTLP/HTTP endpoint, with its headers, span content and workspace coverage. The attribute tells whether a caller or the API disabled the destination and, when the API did, why. It is nested under `disabled`, one of the two attributes inside `state`, which shows whether the destination receives deliveries:

```
state.disabled.reason
```

Because the attribute is read-only, it reports the cause and is not set in a configuration.